**Finished with Alice's vault (Managed Agents, Ruby)**

Once an application decides to archive a vault that it created earlier for a user's MCP server credentials, the input it supplies is the vault ID. In the Ruby SDK for Claude Managed Agents (beta), that ID is available as `vault.id` on the object returned at creation. It goes in as the positional argument of `client.beta.vaults.archive`.

```ruby
vault = client.beta.vaults.create(
  display_name: "Alice",
  metadata: {external_user_id: "usr_abc123"}
)

# Later
client.beta.vaults.archive(vault.id)
```